# Handover checklist: the person who linked an app is leaving your company

Linked billing lets a third-party app bill its Claude API usage to your Claude organization. It is part of Claude Platform OAuth, which is in beta, so its behavior can change. Use this checklist when the colleague who approved such an app moves on.

1. **Don't expect the link to break.** Your whole organization holds the connection, not the approver, so it survives their departure.
2. **Name a new caretaker.** Any member with the Admin or Billing role can open the Linked platforms page in the Claude Console (https://platform.claude.com/keys/linked-platforms) and see what the app has cost this month.
3. **Check which cap governs the app.** A spend cap limits what an app can bill you each month. An app without its own cap falls under your default cap, and every such app gets the whole default amount. A $100 default with three uncapped apps means $100 for each one.
4. **Adjust caps if needed.** Click the app, then **Set spend cap** or **Edit spend cap**. For the default, go to **Default spend cap** and click **Set default** or **Edit**.
5. **Remove a cap with care.** **Edit spend cap** followed by **Remove cap** drops the app's own cap. The default then takes over, and if you have no default, the app is uncapped.
6. **Unlink apps nobody uses.** Click the app, click **Unlink**, and confirm in the dialog box. Anthropic emails your Admin and Billing members, but the message doesn't say who unlinked the app, so tell your colleagues yourself if they should know. The only other ending that produces an email is the app's back end closing the connection through the API.